Even with an executable file in place, a Code session in Claude Desktop on 3P can fail to start because of how the organization's launcher is written into the settings. Administrators name this corporate launcher, which starts Claude Code on the organization's behalf, through `processWrapper` or the `CLAUDE_CODE_PROCESS_WRAPPER` entry in the `env` block of Claude Code's managed settings. A malformed value blocks the session on a macOS or Linux device or SSH host. The rule to compare it against is Claude Code's launcher value format.